Code that tries to extract pictures from a session transcript will come away with none, because images and other binary content are left out of the transcripts that Anthropic's Compliance API returns. For a session that ran on a user's machine, known as a local session, the omission is visible: at the spot where the binary content would have been, the transcript contains a placeholder `text` block.